**When you really do want to change the main checkout**

Freelance web developer Jonah wants to pull the latest changes into his project's main folder. He asks Claude twice, rephrasing each time, but his Claude Code session is isolated in a worktree and both attempts are refused.

The refusals come from Claude Code's worktree isolation checks. In a worktree-isolated session, they refuse a Bash, PowerShell, or Monitor command that would run in the main checkout, and a Bash or Monitor command that points git there. The refusal message calls the main checkout the "shared checkout" and says that the session's git commands must stay in its own worktree.

To act on the main checkout on purpose, run the command yourself in a terminal outside the session. Jonah opens a separate terminal, goes to the main checkout, and runs the pull there.